Cheaper tokens come with fewer controls when an application leaves Claude Opus 5 for Claude Opus 5.6. Any Messages API request that switches thinking off or forces a tool call needs revision, since the newer model allows neither. Requests that never set an effort level will run at a lower default than before. These are not the only differences, so the full Claude Opus 5 checklist in the Claude Opus 5.6 migration guide also applies.